**Q: Do I need to list every command in `plugin.json` for my Claude Code plugin to find them?**

No. Files under `commands/` are found by Claude Code's default scan. The `commands` key in `.claude-plugin/plugin.json` is needed in only two situations: you want command files to live somewhere other than `commands/`, or you want to define a short command in the manifest with no separate Markdown file.

The key accepts three shapes: a single path, an array of paths, or an object whose keys are command names and whose values supply either a `source` file or inline `content`. One caution: setting the key makes Claude Code read it instead of scanning `commands/`, so it replaces the default folder rather than adding to it.